**When I tell `/apollo:prospect` in the Apollo plugin something like "fintech companies in New York with 50-500 employees", which Apollo fields does the company side turn into?**

The skill extracts structured company filters from your ideal customer profile (ICP) description, using four mappings. Industry or vertical keywords, such as fintech, go to `q_organization_keyword_tags`. Employee count ranges, such as 50-500, go to `organization_num_employees_ranges`. Company locations, such as New York, go to `organization_locations`. If you name specific domains, those go to `q_organization_domains_list`. Your example contains no domains, so the first three filters are the ones it supplies.